In the morning, Tomás wants to approve every change Claude makes to his game's save system. By afternoon he is renaming sprite variables and is tired of being asked. In the Claude Code VS Code extension, the setting that controls when Claude asks for approval is the permission mode, and he can switch it from the chat panel.

The current mode's name appears at the bottom of the prompt box, the field where he types to Claude. Tomás clicks that name and selects a mode such as **Auto**, **Manual**, **Plan**, or **Accept edits**. For the save system he picks **Manual**, where Claude asks before file edits and most shell commands. For the renaming he picks **Accept edits**, where Claude edits most files in the workspace without asking.